**Q: No SDK, raw HTTP only. What are the routes to read, change and add a single memory?**

For Claude Managed Agents memory stores (beta), use these:

- `GET /v1/memory_stores/{memory_store_id}/memories/{memory_id}` returns the memory's latest version with its full content.
- `POST /v1/memory_stores/{memory_store_id}/memories/{memory_id}` updates that memory.
- `POST /v1/memory_stores/{memory_store_id}/memories` creates a new memory.

Reading and updating share the path that ends in the memory's ID and differ by HTTP method. Creating goes to the collection path with no memory ID, and it does not overwrite.

Send the `agent-memory-2026-07-22` beta header on memory store calls, and don't add `managed-agents-2026-04-01` next to it, since the pair returns a `400` error. Amazon Bedrock is the exception: memory store requests there use `managed-agents-2026-04-01`, and `agent-memory-2026-07-22` shouldn't be sent.